**After I create a plugin through the API, is it a draft until I pick a version, or is the upload already the live one?**

The upload is already the served version, meaning the version that members are given. In the Plugins API (Claude Enterprise organizations only), a single `POST /v1/organizations/plugins` creates an organization-owned plugin along with its first version and makes that first version the served one. The response is the plugin object, which includes `served_version_id` and `latest_version_id`. No separate call is needed to select the first version.

The request needs an Enterprise Admin API key with the `write:plugins` scope, and the files must meet the Plugins API upload requirements. An upload that breaks those requirements is refused with a `400`.